Composer, the Claude-powered AI agent on Vapi's voice agent platform, was linked to higher activation in the Vapi case study. Compared with users who didn't engage it, Composer users were 2x more likely to reach 10 call minutes, which Vapi defines as initial activation. They were nearly 3x more likely to reach 100 call minutes, Vapi's milestone for sustained platform usage. Users who engaged Composer after a failed first call were 3x more likely to reach deep activation rather than churning.